**Claude Tag connectors and resource scope**

A Claude Tag connector gives Claude its own credential for a tool so it can act there from Slack channels. The connector has no control for choosing which pages, folders, or projects inside that tool Claude may open. Whatever the connected account can access, Claude can access through the connector. An admin who wants Claude limited to part of a tool's content makes that change on the account in the tool itself, by reducing what the account is allowed to see.